Fatima, an IT administrator, can see in a chat export that someone attached a PDF to a question for Claude. She wants a copy of the file and a way to check that her download matches it.

Get chat messages in the Claude Compliance API, `GET /v1/compliance/apps/chats/{claude_chat_id}/messages`, lists a user's uploaded binary attachments in each message's `files` field, which may be null. An entry includes `id`, `filename`, `created_at`, `mime_type` (such as `application/pdf`) and `md5`. The `md5` value is the lowercase hex MD5 hash of the file's preferred downloadable variant, recorded at upload time. It is null when no hash is stored, so her check has to allow for that case.

To get the file itself, she puts the entry's `id` into the download path:

```
GET /v1/compliance/apps/chats/files/{claude_file_id}/content
```